**Can my CI job, which authenticates by federation, promote a Claude Platform service account to admin? What if the account is admin already?**

It cannot in either case. A federated token, which comes from Workload Identity Federation and acts as a service account, cannot set `organization_role` to `admin`. The limit covers new service accounts and existing ones, including an account that already holds the `admin` role.

To set that role, use the Claude Console or an interactive token. An interactive token comes from your own login, such as `ant auth login --profile admin --admin`, and acts as a user.

A related limit applies to organization admins: a federated token cannot invite, change, or remove them. For service accounts that your CI job creates through the Admin API, set `organization_role` to `developer`.